A dream's `instructions` apply across the entire dreaming pipeline in Claude Managed Agents and steer what it synthesizes. The dream, a research preview job on the Claude API, builds a reorganized memory store from an existing store and past sessions. The text supplied influences three decisions: which material gets a close reading, what is merged or dropped, and how the output store is structured. A Python example that sets a priority and an exclusion:

```python
instructions="Focus on coding-style preferences; ignore one-off debugging notes."
```